Before changing how Claude Code's pane of uncommitted changes refreshes, an open-source contributor wants a checklist of everything it asks about time and about the current conversation. He plans to search the code for each item.

The pane is the `diff` mod, a Claude Code plugin whose hooks are functions of the form `($, e, next)`. For time, it makes three calls on `$`: `clock.after`, `clock.every` and `clock.now`. For the session, it makes four: `session.cwd`, `session.id`, `session.messages` and `session.root`.

Timing is part of the behaviour he will be touching. While the pane is open, the `diff` mod polls the repository's HEAD so that a commit or checkout made elsewhere shows, and it waits after a slow fetch. Those seven names make up his checklist.